Enrollment gaps and pre-log history are the sole reasons an Access Transparency event reaches the Compliance API Activity Feed with no position in the beta transparency log. A gap is the time before enrollment or between un-enrolling and re-enrolling. Pre-log history means events recorded before your log was created, including the older events of an organization enrolled before the transparency log was introduced. Such events omit the `transparency_log_leaf_index` key entirely instead of setting it to `null`, and a robust verifier treats the two the same.